**Q: Fresh Claude Desktop on 3P device, no Claude Code managed settings yet. What should `managed-settings.json` contain for Auto mode, and can I drop the `parentSettingsBehavior` line?**

This file describes an internal service to the Auto mode safety classifier, which reviews Claude's actions:

```json
{
  "parentSettingsBehavior": "merge",
  "autoMode": {
    "environment": [
      "$defaults",
      "Key internal services: the ticket tracker at tickets.example.corp"
    ]
  }
}
```

Keep `parentSettingsBehavior`. Without it, Claude Code ignores the managed policy values that Claude Desktop supplies to tasks and Code sessions. The exception is a Code session that gets `code` settings from a Claude apps gateway. This example fits a device with no other Claude Code managed settings; on a device that has some, add the `autoMode` block to them.